`mcp_servers` accepts several server definitions, so one Messages API request using the beta MCP connector can reach multiple Model Context Protocol (MCP) servers. In this example every definition has its own `type`, `url`, `name` and `authorization_token`. The `tools` array then needs a corresponding `mcp_toolset` for each server, linked through `mcp_server_name`.

```json
{
  "mcp_servers": [
    {
      "type": "url",
      "url": "https://mcp.example1.com/sse",
      "name": "mcp-server-1",
      "authorization_token": "TOKEN1"
    },
    {
      "type": "url",
      "url": "https://mcp.example2.com/sse",
      "name": "mcp-server-2",
      "authorization_token": "TOKEN2"
    }
  ],
  "tools": [
    { "type": "mcp_toolset", "mcp_server_name": "mcp-server-1" },
    { "type": "mcp_toolset", "mcp_server_name": "mcp-server-2" }
  ]
}
```